**Sanity check for a fresh knowledge base prompt on Claude, in one sentence?**

Append the self-test line from Anthropic's IT support example:

```text
Write some test questions for yourself and answer them using the knowledge base, just to make sure you understand how to use the knowledge base properly.
```

In that example the line closes the user prompt, directly after the response template. The knowledge base holds two entries, and Claude's sample reply contains two simulated user questions, one answered from each. The first imagined user can't log into email and suspects a forgotten password, which Claude handles with the Active Directory password entry. The second is working from home and asks how to reach internal resources, which draws on the VPN entry. Reading such a trial run lets you see how the entries get applied.